**How to speed up slow commands in a Claude Opus 5.6 agent**

Claude Opus 5.6 can spend a long time on tests, builds, and scripts. An application that calls the Claude API directly can shorten this with a reminder sent as a system message within the conversation.

1. Time each command that the agent runs.
2. When one lasts more than 15 seconds, send the reminder below as a system message.
3. Send it no more than once per minute.
4. Keep every reminder in the conversation history.

```text
One of your commands was slow. From now on, make slow commands finish sooner. Still run every test and check you normally would, just as often, including the slow ones. Split slow commands, such as test suites, into parts that don't depend on each other and run them at the same time in one tool call. When you write a script to check or measure something, make it finish in about a minute, unless you need a longer run to get a reliable answer. Don't save time in a way that could overload the computer, damage the user's project, or make the results less reliable. Before deleting something you didn't create, look at what it contains, and ask first if it holds anything the user didn't mention. Still ask for authorization when you normally would, and keep working if the user asked you to.
```

The first half seeks speed through parallel runs and short scripts while leaving test coverage intact. The second half limits how that speed may be gained, covering machine load, the user's project, deletions, and authorization.

Placement matters. As a system message, the reminder lowered average time by roughly 15 percent in Anthropic's testing, with similar quality and slightly higher cost. The same words in the system prompt gave about 8 percent.